Kwame writes provisioning scripts for a university research lab. One service account already belongs to a workspace, and he wants to change that existing membership. He assumes the Claude API uses PUT or PATCH for such a change, but Update Service Account Workspace Member uses POST:

```
POST /v1/organizations/workspaces/{workspace_id}/service_accounts/{service_account_id}
```

Create Service Account Workspace Member is also a POST, so the path is what separates the two. The update path ends with `{service_account_id}`, while the create path stops at `service_accounts`. Kwame's script has to authenticate with an OAuth access token that has the `org:admin` scope, which comes from `ant auth login --scope org:admin` or from a workload identity federation rule. The update endpoint does not accept Admin API keys.